**I generate one retrieval index per prompt variant and run many eval reps on each. The confidence intervals are tight, so my comparisons are solid, right?**

Tight intervals prove less than you think in that setup. In a hillclimb on a Claude-powered app (repeated rounds of editing and re-running a fixed eval), if the index is built once per variant and every rep reads that same build, the reps and their confidence intervals capture only the noise of scoring one fixed index. Building the index is also random, and you have sampled that randomness exactly once per variant. No gate in the loop can see it. A variant may look reliably better because it drew a lucky build, with narrow intervals around the lucky number.